Each quarter, the finance lead at a restaurant franchise group adjusts the margin formulas in a local directory called `financial_skill`. The developer's habit has been to upload it as a brand-new bundle, then hunt through three services to replace the old identifier.

The directory is a custom Agent Skill, a folder of instructions and scripts uploaded to the Claude API, and Skills support versioning. Creating a new version under the existing `skill_id` updates the files without a second Skill. In the Python SDK:

```python
from anthropic.lib import files_from_dir

client = anthropic.Anthropic()

new_version = client.skills.versions.create(
    skill_id="skill_01AbCdEfGhIjKlMnOpQrStUv",
    files=files_from_dir("financial_skill"),
)
```

The helper `files_from_dir`, imported from `anthropic.lib`, uploads the whole directory. That matters because a version is a complete snapshot, and files left out are not carried over. The `name` in `SKILL.md` has to match the Skill's existing name.